**Q: I heard Claude Code plugs into Visual Studio. My team works in Visual Studio 2022 all day, and I'd love to try it there. Where do I find the integration?**

There isn't one to find: Claude Code currently has no integration with Microsoft Visual Studio 2022. What you heard about was probably VS Code, which has a similar name but is a different editor, and Claude Code does support it.

The IDEs that Claude Code currently supports fall into two families. The first is VS Code together with its forks, including Cursor. The second is the JetBrains family, which covers IntelliJ, PyCharm and other JetBrains IDEs. To use Claude Code with an IDE integration, work in one of those editors.